**Claude as a customer support agent: Anthropic's stated case**

Anthropic's customer support solutions page on claude.com presents Claude as a way to build AI support agents "with a more human touch." Two qualities carry the argument: enhanced reasoning and a human-like tone. With those, Anthropic says, Claude draws on a company's internal knowledge and takes relevant action across systems and tools. These claims refer to Claude in general and are not tied to a numbered model version.

Three benefits are listed for support teams. The first concerns speed: intelligent conversation routing helps customers faster. The second concerns reach: responses are personalized and can be delivered in any language, across any channel. The third concerns outcomes: resolution times and support costs fall while customer satisfaction rises.

Several testimonials on the page echo the themes of tone and reasoning. Fergal Reid, a VP of AI, said, "With Claude, we’re not just automating customer service—we’re elevating it to truly human quality." Reid added that this lets support teams think more strategically about customer experience and what makes interactions genuinely valuable.

John Wang, a co-founder, named both qualities directly, calling the reasoning capabilities "significantly better" and saying the conversational tone "feels much more natural even out of the box." According to Wang, Claude performed so well that the company was reevaluating its entire model infrastructure.

Michael Griffiths, a Senior Director of Data Science, focused on the conversations themselves. In Griffiths's view, Claude fundamentally changes what is possible in automated customer care, because nuanced, context-aware conversations held through secure enterprise channels open entirely new possibilities for how companies and customers interact.